A blank value no longer becomes a Java client's Claude API credential. SDK v2's `fromEnv()` took an empty string as the key or token, while v3, on API version `2026-10-21`, regards it as not set. This applies to variables such as `ANTHROPIC_API_KEY` and `ANTHROPIC_AUTH_TOKEN`, and equally to the system properties that v3 counts as environment: `anthropic.apiKey` and `anthropic.authToken`.